The system prompt of a piano-lesson companion tells the agent to look in a notes directory for what each student practiced last week. On Claude Managed Agents on Amazon Bedrock (beta), the agent finds no such directory.

A memory store isn't mounted as a directory on Amazon Bedrock. The agent reaches it through the memory toolset, so the developer adds `memory_toolset_20261030` to the agent's tools. In the Python SDK, the stores themselves are under `client.beta.memory_stores`.

One default deserves attention. The memory toolset's default permission policy is `always_allow`, which runs its calls without approval, deletes included. A teacher who wants to review changes to student notes needs this policy in the toolset's `default_config.permission_policy`, and on any `configs` entry that names another policy:

```json
{"type": "always_ask"}
```

The client must then handle the calls that wait.